**If I set a plugin's org-wide installation preference to the same value its marketplace already defaults to, that's harmless and it keeps following the marketplace, right?**

That is a mistaken assumption. With the Claude Plugins API's Set Plugin Installation Setting endpoint (`POST /v1/organizations/plugins/{plugin_id}/installation_settings/{target}`, for Claude Enterprise organizations), any write to the `organization` target stops the Plugin from inheriting its marketplace's default. This happens even when the value you send is identical to that default. Suppose the marketplace default is `available` and you write `available` to `organization`: the value looks unchanged, but the Plugin now holds its own organization-wide setting and no longer inherits from the marketplace. To keep inheritance, leave the `organization` target unwritten.